**I'm new to Skills and want to build a little table of versions. What information does each entry give me?**

The example 200 response for the Claude API's beta List Skill Versions endpoint (`GET /v1/skills/{skill_id}/versions`) shows six fields on each item in the `data` array:

```json
{
  "data": [
    {
      "id": "id",
      "created_at": "2024-10-30T23:58:27.427722Z",
      "description": "description",
      "name": "name",
      "skill_id": "skill_01JAbcdefghijklmnopqrstuvw",
      "type": "skill_version"
    }
  ],
  "next_page": "next_page"
}
```

Each item carries an `id`, a `created_at` timestamp, a `description`, a `name`, a `skill_id` and a `type`, whose value in the example is "skill_version". For a table, `name`, `description`, `created_at` and `id` make natural columns. The `next_page` field sits outside the items and is used for pagination.